A legal team reviewing a beta before a rollout on Claude Platform would start from the contract that the company already has with Anthropic. The Service Specific Terms, the Commercial Terms of Service and the Internal use only terms are the kinds of agreement under which one such beta is offered, and that beta is Enterprise Frontier Safeguards (EFS).